Asking for reasoning in plain prompt text, with the Claude API's thinking feature turned off, normally means telling the model to think the problem through. One model calls for different phrasing. Instead of "Think about which shipping route is cheapest," try "Consider which shipping route is cheapest," or build the sentence around "evaluate" or "reason through." The model in question is Claude Opus 4.5, which shows particular sensitivity to "think" and related forms of the word while thinking is off.